Mei is writing tests for an automation tool at an accounting software company. The tool switches on activity recording for the company's Claude organization, and she needs a realistic mock of what a successful call sends back.

The tool calls the Claude API's Update Compliance Settings endpoint, `POST /v1/organizations/compliance_settings`. On success it answers with HTTP 200 and an `OrganizationComplianceSettings` object. After a request that enables the Compliance API, the response looks like this:

```json
{
  "state": {
    "type": "enabled"
  },
  "type": "compliance_settings"
}
```

Mei's mock should keep the two `type` fields distinct. The outer one has the value `"compliance_settings"`, while the one nested under `state` shows whether the Compliance API is enabled. Her fixture should keep `state` as an object in every case, since the response uses that form even when the request sent the string shorthand `"enabled"`.